To cut costs on a warehouse-scheduling assistant, a developer sketches a design in which a cheap Claude model handles routine requests and a stronger one helps with hard cases. He has no numbers for judging whether the added complexity pays.

The step before adding a second model is an effort sweep on the model he already uses. The Claude `effort` parameter governs how much thinking, tool calling, and self-verification the model does, and lower levels usually cost less per task. He takes a sample of real scheduling traffic, runs it at two or three levels such as `low`, `medium`, and `high`, and records accuracy and cost per task. Each level gets a separate session.

The resulting accuracy-versus-cost curve is the baseline that any multimodel strategy, such as an advisor or an orchestrator, must beat. If the two-model design doesn't improve on that curve, the single model at a tuned level is the better choice.